The `version` field (`Version` in C# and Go) controls which version of a skill an agent gets in Claude Managed Agents (beta). It sits in an entry of the agent's `skills` array, the list that attaches filesystem-based expertise. The value is either a specific version to pin or `latest`. Omitting the field yields `latest`. Pre-built Anthropic skills and custom skills both accept it, as this Python entry shows for a pre-built one:

```python
{"type": "anthropic", "skill_id": "xlsx", "version": "latest"}
```